Claude Sheets supports shared editing of the spreadsheets that Claude builds from a prompt. Once the user shares a sheet, their team can work on it alongside the user and Claude, so all three edit the same spreadsheet together. Anthropic described this sharing when it announced the Claude Sheets beta on November 10, 2026.